For end-of-term feedback, a music school's practice app continues hundreds of saved student chats through the Message Batches API on Claude Opus 5.6. The job tidies old messages first and sends the thinking blocks along. No item reports a problem, although the same tidied chat gets a 400 error as an ordinary request.

The tidying fails the prefix check, which catches changes to `system`, `tools`, or earlier messages made after a thinking block was produced. Claude Opus 5.6 normally rejects such a request. The Message Batches API is an exception: an item that leaves `prefix_mismatch_behavior` unset gets no error, and the API can drop the failing thinking blocks.

An error-free batch therefore doesn't show that the earlier reasoning was kept. To keep it valid, leave the saved turns exactly as they were and add the feedback request as a new final message.